**Q: I was thinking of having Claude reorder office supplies and email my vendors automatically each month. Good use of a scheduled task?**

No, both of those are things to keep off a schedule. Claude's scheduled tasks run when you're not watching, so you aren't there to catch a mistake as it happens. Don't schedule tasks that:

- access sensitive files
- send messages on your behalf
- make purchases
- take other actions that are difficult to undo

Reordering supplies is a purchase, and emailing vendors is sending messages as you. Work such as a daily briefing, a weekly report, or recurring research suits scheduled tasks in Claude Cowork better.